**Qualified Health and the UT System: planned expansion**

Qualified Health and the University of Texas System (UT System) plan to take their Claude-powered patient screening beyond cardiology. Anthropic's case study names five additional areas: primary care, vascular, GI (gastrointestinal), rheumatology and neurology. The stated target for the expansion is the end of 2026. The case study presents this as a plan and does not describe it as complete.